Two companies collaborate on a screenwriting tool. One drafts scenes with Claude Fable 5.2 and exports the conversations, thinking blocks included. The other continues them from its own, unlinked account on the Claude API. Nothing fails, but a developer wants evidence of whether the exported reasoning is used.

It isn't. Thinking blocks from Claude Fable 5.2 and Claude Mythos 5.2 are account-bound: they work in the account that produced them or in one linked to it. When a different account sends such a block, the API removes it before it reaches the model, and the request still succeeds.

To see the drops, she sends the `thinking-binding-controls-2026-08-01` beta header, which does this on the Claude API and on Claude Models on Google Cloud (Google managed). The response then lists every dropped block in `input_transformations` with:

```text
reason: "organization_binding_mismatch"
```